**Extending the allowance when a user adds work**

Midway through a wedding-planning session, the couple asks the assistant to compare caterers as well as venues. The token allowance chosen at the start no longer covers the job, and the developer wonders whether to restart.

No restart is needed. Task budgets, a beta feature of the Claude API's Messages API, give Claude an advisory token total for an agentic loop, and the value can change partway through. Send a new `task_budget` in the top-level `output_config` on the next request, keeping the `task-budgets-2026-03-13` header. For Claude Opus 5.6 in Python:

```python
output_config = {
    "task_budget": {"type": "tokens", "total": 128000},
}
```

Java and PHP use `taskBudget` inside `outputConfig`, and C# and Go use `TaskBudget` inside `OutputConfig`. Expect a caching cost: the budget is rendered into the prompt, so cache entries created under the earlier value won't match.